A handler for streamed Claude Messages API responses may meet an answer that has reasoning in front of it, or an answer with no thinking block at all, under the same request settings. Both are normal when the decision to think belongs to Claude. If `claude-opus-5-6` does think, its thinking block is streamed first and the text block follows. The feature behind this is adaptive thinking, which a request selects with `"type": "adaptive"` in its `thinking` parameter.